**Q: My Managed Agents client has always waited for the session to go idle, then answered the pending tool calls. With async tools on, some calls just hang. Why?**

Waiting for idle is no longer a reliable trigger. Async tools let a Claude Managed Agents agent keep working while its tool calls run, so the session stays `running` as long as anything else can continue. A call can be waiting on your client the whole time without a `session.status_idle` event ever appearing, and the `session.status_idled` webhook might never fire for it either. Change the trigger in your code: answer each call when its tool-use event, such as `agent.custom_tool_use`, arrives on the stream, whatever the session's status is at that moment.